**Credentials first, vault second**

A complete cleanup of an end user's stored tokens in Claude Managed Agents takes two steps in a set order. Begin with the credentials, and finish with the vault that contains them. The order matters because a vault's credentials are not archived automatically when the vault is archived. In the Anthropic Python SDK, the first step is `client.beta.vaults.credentials.archive`, called for each credential, and the second is `client.beta.vaults.archive`. Both methods are in the `beta` namespace.

```python
# client = Anthropic(); vault holds one credential
client.beta.vaults.credentials.archive(credential.id, vault_id=vault.id)  # step 1
client.beta.vaults.archive(vault.id)  # step 2
```